`requiredMinimumVersion` and `requiredMaximumVersion` are managed settings that Claude Code, Anthropic's agentic coding tool for the terminal, gained in version 2.1.163. Together they describe an allowed range of Claude Code versions, with one setting for the lower bound and the other for the upper bound. When the installed version falls outside that range, Claude Code refuses to start, and it directs the user to an approved version.